**How an attached MCP resource starts out current**

Whoever attaches an event agenda from an MCP server can receive the newest session times if the server's code hands back the agenda's text as it currently stands. That code is a function, and writing one is how a developer adds a resource (data such as a document) to the server. Prompts, which are saved messages, are added the same way, with a function that returns the message. After the person sends their message, the attached resource shows the data as it was at sending time.